Getting meaningfully different designs from one run to the next can be handled in the prompt. A site-building tool, for example, can add the instruction below so that its user sees four directions and chooses one before implementation begins.

```text
Before building, propose 4 distinct visual directions tailored to this brief (each as: bg hex / accent hex / typeface — one-line rationale). Ask the user to pick one, then implement only that direction.
```

If `temperature` was that tool's earlier way of varying designs, this is the technique to adopt on Claude Opus 4.8: have the model propose options first.